**Locating `expires_at` and `reverts_to` in an increase request**

An expiry timestamp, a revert-to value and a request ID are grouped together in the Claude API's example response for a retrieved spend limit increase request. The timestamp is `expires_at`. The revert-to value is `reverts_to`, shown as `{"amount": "50000", "type": "amount"}`. The ID field is `spend_limit_increase_request_id`. In the Get Spend Limit Increase Request example, all three are found inside the response's `spend_summary`, in the object named `auto_raise`.